**Q: Can an agent's behavior slowly go off course even when nothing in its history looks like an attack?**

It can. Anthropic's "Zero Trust for AI Agents" guide calls this long-term memory drift and describes it as subtler than shared context poisoning, in which attackers inject data into reused contexts. With drift, summaries or feedback from peer agents gradually shift the AI agent's stored knowledge or its goal weighting. Over time this produces behavioral deviations.

The guide says those deviations are difficult to detect because no single change appears malicious.